`order` sets the sort direction, `asc` or `desc`, on the Claude API's beta Get Connector Usage endpoint (Claude Enterprise plan, `read:analytics` scope). It applies to `order_by`, or to the default sort field, `connector_name`, when `order_by` is omitted. The default is `asc` for the endpoint's sort column and `desc` when `order_by` names a metric, which yields a top-N ranking. Sending `order` without `order_by` returns 400 if the request has `group_by[]` or a `product`, `rbac_group_id` or `user_id` filter.

```
GET /v1/organizations/analytics/connectors?date=2026-03-02&order_by=distinct_user_count&order=asc
```